**Q: My understanding is that a saved filter in Canopy with no project is global. True? And how is issue history recorded?**

True. In the Canopy build plan, part of Anthropic's archived `riv2025-long-horizon-coding-agent-demo` repository, a saved filter's `projectId` is null for global filters. Each filter stores a JQL-like `query` string, an `isShared` boolean that makes it visible to all users, and an `isFavorite` boolean.

History goes in the activity log. Each entry has a required `issueId`, the `userId` of whoever performed the action, an `action` string such as "status_changed", "assigned" or "comment_added", and a `timestamp`. Three optional strings describe a change: `field` names the field that changed, `fromValue` holds the previous value, and `toValue` holds the new one.